Suppose an alert fires or a chat message comes in while you are away from the terminal, and you want it handed to the Claude Code session already open on your machine, with no new cloud session and no polling. The feature that does this is called channels. Events arrive only while your session is open. Channels are a research preview that needs a claude.ai login or a Console API key, plus explicit enablement in Team and Enterprise organizations. They don't work through Amazon Bedrock, Microsoft Foundry, or Google Cloud's Agent Platform.